**One block type, several origins for a document (Claude API, C#)**

Whether a document arrives as base64 PDF data, a PDF URL, plain text, content blocks or a file, C# code for Claude uses the same block class, `DocumentBlockParam`, and varies only its `Source`. The matching classes are `Base64PdfSource`, `UrlPdfSource`, `PlainTextSource`, `ContentBlockSource` and `FileDocumentSource`. The C# SDK groups all five under the union that types the `Source` property, `DocumentBlockParamSource`.

```csharp
var doc = new DocumentBlockParam {
    Source = new Base64PdfSource { Data = base64String },
};
```